# Walking Through a Conversation with ASAPP's GenerativeAgent

ASAPP's GenerativeAgent is an automated customer service solution powered by Claude. Anthropic's case study on ASAPP, which names no specific Claude version, describes how conversations with it tended to unfold. The steps below follow that account in order.

1. **Setup by the business.** Before any customer arrives, the company using ASAPP's platform can instruct GenerativeAgent on how to help solve customer problems. The case study said Claude follows these instructions from business users, which is why alignment matters to ASAPP.

2. **Opening exchanges.** Customers begin with terse, command-like input. Nirmal Mukhi, VP of AI Engineering at ASAPP, explained the habit: "As humans, we're used to speaking with automated systems in certain ways. We expect a very rigid, menu-driven system."

3. **Filling gaps.** When GenerativeAgent needs more information, Claude engages the customer naturally with clarifying questions.

4. **A change in register.** Within just a few exchanges, customers switch to full, natural conversation. Context carries through the whole exchange, so details given earlier need not be repeated.

5. **Midway.** Customers often pause to ask whether they are talking with a real person.

6. **Closing.** Customers say "thank you" to GenerativeAgent at the end.

Conversations like these connect to ASAPP's longer-term vision, in which AI takes on routine exchanges while human customer service roles evolve toward higher-leverage, uniquely human skills. ASAPP acknowledges that organizational adoption takes time and that the change requires careful, thoughtful implementation.